Hard reasoning, such as the customer email replies written by his agent Henji, is the only case in which Anthropic Japan sales rep Shahboz Ibragimov gives an agent more time to think before answering. He treats this as its own per-agent decision across the Nakama fleet on Claude Managed Agents, independent of which model the agent uses. The setting he adjusts is the effort level.